Your bucket for Enterprise Frontier Safeguards (beta) on Claude Platform on AWS can live in a different AWS account from the one used at sign-up. The Claude Console assumes the sign-up account and prefills its ID, so a bucket meant for another account requires replacing the value of **AWS account ID** in the **Connect storage** dialog. Whichever account holds the bucket, workspaces can start using it once it has passed **Test setup**.